**Q: I'm new to Zoom's Smart Embed and want my app to react to phone calls. I assume it only tells me when a call rings, connects and ends. Is that everything?**

No, there are more call events than those three. The Smart Embed Event Contract, a reference file in the partner-built Zoom plugin for Claude, lists seven call-related event types that Smart Embed emits:

- `zp-call-ringing-event`
- `zp-call-connected-event`
- `zp-call-ended-event`
- `zp-call-log-completed-event`
- `zp-call-recording-completed-event`
- `zp-call-voicemail-received-event`
- `zp-ai-call-summary-event`

Your three are the first three on that list. The other four are named for a completed call log, a completed recording, a received voicemail and an AI call summary. Watch the spelling of the last one: it begins with `zp-ai-call-`, whereas the other six begin with `zp-call-`.